Before recommending an automated bug fixer to her team, engineering manager Beatrix wants a test whose answers she already knows. She saves this as `utils.py`:

```python
def calculate_average(numbers):
    total = 0
    for num in numbers:
        total += num
    return total / len(numbers)


def get_user_name(user):
    return user["name"].upper()
```

`calculate_average([])` crashes with division by zero, and `get_user_name(None)` crashes with a TypeError.

She points a Python Claude Agent SDK agent at it, calling `query` with the prompt "Review utils.py for bugs that would cause crashes. Fix any issues you find." and `ClaudeAgentOptions(allowed_tools=["Read", "Glob"], permission_mode="acceptEdits")`. Her loop prints text blocks, tool names and `f"Done: {message.subtype}"` for the `ResultMessage`.

The agent autonomously reads the file, identifies the edge cases that would crash and edits the file to add error handling. The terminal shows its reasoning and each tool call, then `Done: success`, where `success` is the result message's `subtype`. Afterwards `utils.py` contains defensive code for empty lists and null users.